Someone who hands Claude a job on a GitHub pull request or issue can see how far it has got by looking at a set of checkboxes. They are not static: they change dynamically as tasks are completed. These visual indicators make up the progress tracking feature of Claude Code Action, published as anthropics/claude-code-action.